Once a credential exists in a beta Managed Agents vault, the Anthropic TypeScript SDK addresses it by the credential's own ID in the first argument, although the URL also contains the vault's ID. Fetching, changing and archiving it each return `BetaManagedAgentsCredential`, whereas removing it returns `BetaManagedAgentsDeletedCredential`. The four methods, found under `client.beta.vaults.credentials`, are `retrieve`, `update`, `archive` and `delete`.

```
// GET /v1/vaults/{vault_id}/credentials/{credential_id}
client.beta.vaults.credentials.retrieve(credentialID, { ...params })
// POST /v1/vaults/{vault_id}/credentials/{credential_id}
client.beta.vaults.credentials.update(credentialID, { ...params })
// POST /v1/vaults/{vault_id}/credentials/{credential_id}/archive
client.beta.vaults.credentials.archive(credentialID, { ...params })
// DELETE /v1/vaults/{vault_id}/credentials/{credential_id}
client.beta.vaults.credentials.delete(credentialID, { ...params })
```